**Recording what a design study varied**

Suppose a study varies a bracket's wall thickness from 3.0 to 5.0 mm in steps of 0.5. That parameter has to be written down with a name, a unit, a range and a step (or, in place of a step, a sampling strategy). The claude-for-manufacturing plugin's variant manifest holds one such object for each varied parameter in a header list that may not be omitted, called `parameters_varied`.

```yaml
parameters_varied:
  - { name: wall_thickness, unit: mm, range: [3.0, 5.0], step: 0.5 }
```